A finance analyst reviewing a proposal to predict callers' problems ahead of time wants reported figures from a company that has done it. Anthropic's customer case study on Capitec, a South African bank with over 26 million clients, gives two. Capitec Pulse cut call-center handling time by about 30%, and client satisfaction rose by roughly 35%. Both numbers are approximate and are the case study's own. Capitec Pulse runs on Claude through Amazon Bedrock and works out why a client is calling before the call connects, so the person who answers can open with the likely problem. Before it was introduced, clients who called were asked questions to work out the reason for the call.